**Q: I'm building an MCP server in TypeScript and want a log line each time my tool runs. What's the safe way to do that?**

Call `console.error`, which writes to stderr, inside the tool handler before it returns:

```typescript
import { McpServer } from "@modelcontextprotocol/server";
import { z } from "zod";

const server = new McpServer({ name: "reports", version: "1.0.0" });

server.registerTool(
  "fetch_report",
  {
    description: "Fetch a report by id.",
    inputSchema: z.object({ reportId: z.string() }),
  },
  async ({ reportId }) => {
    console.error(`Fetching report ${reportId}`);
    return {
      content: [{ type: "text", text: `Report ${reportId} is ready.` }],
    };
  },
);
```

For a Model Context Protocol server on the local stdio transport, the host application captures these messages automatically. Logging to stdout would interfere with protocol operation. Over Streamable HTTP, the client does not capture stderr, so collect logs on the server side or through OpenTelemetry.